Status counts, average time to sign, value in flight and a view of stuck documents together form the signing pipeline report available through the PandaDoc plugin for Claude. The calculation happens client-side, and the report states both the sample size and the method used. Among the skills in the plugin's Claude marketplace listing, the one that generates this report is `pandadoc-signing-velocity`.